An eighth-grade English teacher has three chores for her planning period: a scoring guide for an essay, a simpler version of a reading passage, and tiered versions of a lesson she taught last year. She asks whether Claude's lesson-building instructions cover any of them.

None of the three belongs to `k12-lesson-plan-creation`, Anthropic's skill for building K-12 lessons from scratch. Its description says not to load it for grading, a rubric, assessment feedback, a quiz or a standards lookup, and tells Claude to answer those requests directly. Her scoring guide is a rubric, so it gets a direct answer. The skill is also not for passage rewrites. Differentiating an existing lesson is the job of a sibling skill, `k12-lesson-differentiation`, which adapts a lesson into below, at and above proficiency-level versions.